**Microsoft Foundry: steps to get Claude Opus 5.6, and any gotchas?**

Create a Claude Opus 5.6 deployment in Microsoft Foundry. In your requests, send that deployment's name as the model ID.

The gotcha is hosting. On Microsoft Foundry, Claude Opus 5.6 is hosted only on Anthropic. Suppose your present deployment runs Claude Opus 5.5, Claude Opus 5, Claude Opus 4.8, Claude Sonnet 5, Claude Sonnet 5.5, or Claude Sonnet 5.6 and is hosted on Azure. In that case, switching changes where your prompts are processed. Look at how your existing deployment is hosted before you cut traffic over.

Pointing at the new deployment may not be the whole job, since requests that work on the older model can return a 400 error on Claude Opus 5.6.